**Getting an artifact's title when the activity only has an ID**

*`title` is blank on artifact activities in the Compliance API Activity Feed. If I re-pull entries from last summer, will those still have it?*

They won't. On September 24, 2026, the Activity Feed stopped returning file names, project document names, and artifact titles. The `filename` and `title` fields on file, project document, and artifact activities became always empty or omitted, and this included activities recorded before the change.

The way to recover a name or title was to look it up by the ID on the activity, using a Compliance Access Key with the `read:compliance_user_data` scope. Make your parser tolerate both cases for these two fields, an empty value and a missing one.